**Troubleshooting Claude Tag: access and behavior in a channel**

These entries cover common surprises with Claude Tag, where teams work with Claude in workspace channels and direct messages (DMs).

*Claude did not use our CRM, tracker, codebase or data warehouse.*
An admin connects a tool to a channel, and Claude can then read from that tool and act in it from the same thread. Check what is reachable at any time by asking:

```
@Claude what tools can you use in this channel?
```

If the tool is not connected, ask your admin.

*No tools are connected, so we assumed Claude could do nothing yet.*
Claude works from the moment it is in the workspace, using the messages, files and discussion already in the channel. It can say what matters in a thread or across channels, find a specific thing and show where it came from, turn a discussion into something concrete to work from, and run ongoing work on its own.

*Claude posted although nobody tagged it.*
That can be expected. Once Claude is active in a channel, it may pitch in when it sees a way to help. Proactivity is a per-channel setting that runs from replying only when tagged to acting on its own. Ask Claude in the channel to change it. That route is unavailable if an admin has locked the setting.

*I want Claude to use my own calendar or email.*
Ask in your DM. There Claude can use the tools connected to your own account, such as calendar, email or docs, and only you see what it sends. Whatever Claude posts in a channel is read by everyone in that channel.